`cancel`, under `client.messages.batches` in the Python SDK for Claude, takes the ID of a Message Batch that is currently processing and cancels it. A Message Batch is a set of Messages requests handled asynchronously. The object returned shows a `processing_status` of `canceling`, and the status changes to `ended` after cancellation is finalized.

```python
import anthropic

client = anthropic.Anthropic()

MESSAGE_BATCH_ID = "msgbatch_01HkcTjaV5uDC8jWR4ZsDV8d"

message_batch = client.messages.batches.cancel(MESSAGE_BATCH_ID)
print(message_batch)
```